A private tutor is deciding whether to let his clients practice with AI-written questions. His worry is simple: a student who drills a mistaken rule will carry it into the exam room believing it.

The `bar-prep-questions` skill in the law-student plugin of Anthropic's claude-for-legal repository builds its "confidence discipline" on that same concern. Its principle reads: "Every question generated states a rule. A wrong rule stated confidently is worse than no question."

In practice this governs what Claude produces. It writes a question normally only when the rule is black-letter in the subject, it marks shaky rules inline with `[UNCERTAIN: specific reason]` so the student verifies them against prep course materials, and where it has no reliable rule it declines to make up a question at all.